An animation student knows that her 3D program can be scripted, but she isn't fluent in code and keeps getting lost in the reference pages. She would rather ask in ordinary sentences. The Blender connector for Claude addresses this: it gives a natural-language way into Blender's Python API and its documentation. The Python API is the programming interface through which Blender can be worked with in code.

She also wants to know who made the link before relying on it. According to the Claude changelog, the Blender developers built this connector. It was announced as one of Claude's new creative-tool connectors, alongside those for Ableton, Adobe for creativity, SketchUp and others. To use it, she connects Blender from Claude's connector directory and then phrases her questions about the API or the documentation in plain language.